Twenty model IDs, spread over five families, can call private Model Context Protocol servers through a tunnel. Opus has seven: `claude-opus-5-6`, `claude-opus-5-5`, `claude-opus-5`, `claude-opus-4-8`, `claude-opus-4-7`, `claude-opus-4-6` and `claude-opus-4-5-20251101`. Sonnet has `claude-sonnet-5-6`, `claude-sonnet-5-5`, `claude-sonnet-5` and `claude-sonnet-4-6`. Mythos has `claude-mythos-5-2`, `claude-mythos-5-1`, `claude-mythos-5` and `claude-mythos-preview`. Fable has `claude-fable-5-2`, `claude-fable-5-1` and `claude-fable-5`. Haiku has `claude-haiku-5-5` and `claude-haiku-4-5-20251001`. This is the model list for MCP tunnels on Claude Platform, in research preview on the Claude API.